# How to stop the official plugin marketplace from registering in a Claude apps gateway deployment

Plugin marketplace downloads never pass through Claude apps gateway. Claude Code fetches them straight from each developer's machine. On a developer's first interactive terminal session it registers the official marketplace, `claude-plugins-official`, by downloading the catalog from `downloads.claude.ai`, with a clone from `github.com` as the fallback if that download fails.

**1. Pick a managed setting.** `CLAUDE_CODE_DISABLE_NONESSENTIAL_TRAFFIC=1` does not prevent this first registration. These options do:

- a `strictKnownMarketplaces` allowlist that leaves `claude-plugins-official` out
- a `blockedMarketplaces` entry that names it
- an environment variable in the managed `env` block:

```json
{
  "env": {
    "CLAUDE_CODE_DISABLE_OFFICIAL_MARKETPLACE_AUTOINSTALL": "1"
  }
}
```

**2. Deliver it in two places.** The gateway sends its policy to developers who have signed in, but the registration can run earlier, before any gateway policy has arrived. Put the setting in the gateway policy's `cli` or `code` block and also in client-side managed settings, the ones deployed to the machine itself, so that the first start is covered.

**3. Consider the other traffic that precedes sign-in.** The Claude Code CLI disables its own usage analytics and error reporting while signed in to a gateway. Until that first sign-in it still sends startup events to Anthropic, even where managed settings force gateway sign-in. If you want those events off, add `DISABLE_TELEMETRY` to the same client-side managed settings that force the sign-in.